**An agent's memory edit is replaced by the store's text**

An agent edits a memory file successfully, and after the next sync the file holds different content from the store instead. In a Claude Managed Agents self-hosted sandbox, this happens when the same memory also changed in the store since the last sync. With `access: "read_write"`, the worker resolves that conflict by writing the store's version over the file, which discards the agent's edit. The behavior belongs to memory stores in self-hosted sandboxes, a beta feature.